**Is claude.ai the only place to use Claude?**

No. Beyond claude.ai, you can work with Claude through these four products:

- Claude Code
- Claude Tag in Slack
- Claude for Microsoft 365
- Claude in Chrome

Three of the names tell you the setting. If your team communicates in Slack, look at Claude Tag. If your work runs on Microsoft 365, look at Claude for Microsoft 365, and if you work in the Chrome browser, look at Claude in Chrome. Developers should consider Claude Code, and the free course "Claude Code in Action" teaches how to use Claude for development workflows.